**Skiers asking about lifts with cold fingers**

People on the mountain open a resort's chat to ask which lifts are running, and they give up if the reply is slow to begin. The developer added "answer fast, keep your thinking minimal" to the system prompt for Claude Sonnet 5.5, but the delay barely moved.

A system prompt that asks Claude Sonnet 5.5 to think less doesn't reliably reduce its thinking. The dependable control is effort, the setting that governs how much the model thinks. Higher effort means a longer wait before the reply starts, and the Claude API default is `high`.

For chat and other latency-sensitive work, the starting point is `medium` or `low`. The developer should set one of those levels, check the answers against real skier questions, and raise effort only if quality turns out to need it.